Writing PCM audio and YUV video data, or passing it on to an AI pipeline, is the final step of a sequence that a Zoom Meeting SDK bot follows once it has joined a meeting. That output depends on a subscription to raw audio and video, which follows two calls. In the Meeting SDK Bot (Linux) guide of the Zoom plugin for Claude, they come in this order:

```text
CanStartRawRecording()
IMeetingRecordingController::StartRawRecording()
```